**Which string goes in the preselected answer?**

Tomás is adding a color question to the Model Context Protocol (MCP) server behind a poster design tool. Each option has a hex code and a human name, and he has written `"default": "Red"` because that is the word designers read. He is unsure whether that is right.

In MCP's titled elicitation enum schemas (`TitledSingleSelectEnumSchema` and `TitledMultiSelectEnumSchema`, schema version 2026-07-28, used in `elicitation/create` forms), every option is a small object with two parts. `const` is the enum value, and `title` is the display label for that option. MCP's own examples put the `const` value in `default`, so Tomás should write the hex code:

```json
{
  "type": "string",
  "oneOf": [
    { "const": "#FF0000", "title": "Red" },
    { "const": "#0000FF", "title": "Blue" }
  ],
  "default": "#FF0000"
}
```

For a titled multi-select field, MCP's example uses an array of `const` values: `["#FF0000", "#00FF00"]`.